No integration is required to start. Pasted code, an uploaded file or a written description of the system is enough input for any command or skill. Connecting outside tools through MCP connectors is an optional layer on top, described by Anthropic with the word "supercharged". This pairing of standalone use and connected use applies throughout the engineering plugin in the `anthropics/knowledge-work-plugins` GitHub repository.